**Q: Programmatic access is marked "recommended" for MCP tunnels. Is the other route deprecated, or safe to build on?**

The manual route is fully supported. MCP tunnels on Claude Platform, currently in research preview, give the tunnel stack (the components you run inside your network) two ways to authenticate to the Tunnels API:

- **Programmatic access**, the recommended one, uses Workload Identity Federation. You set it up while creating the tunnel, and the stack then obtains the tunnel token and registers a CA certificate automatically.
- **Manual** skips federation. You get the tunnel token and register a CA certificate yourself, then supply the token and server certificate to the stack as secrets.

Your deployment tool doesn't restrict the choice: the Helm guide and the Docker Compose guide both have a **Without programmatic access** tab.